**Q: New to Python here. What do I install and run first for the Claude Cookbook knowledge graph guide?**

"Knowledge graph construction with Claude" starts by installing six packages with pip from a notebook cell:

```python
%pip install anthropic requests networkx matplotlib python-dotenv pydantic
```

After that, it calls `load_dotenv()` and creates the client for the Anthropic Python SDK:

```python
import anthropic
from dotenv import load_dotenv

load_dotenv()
client = anthropic.Anthropic()
```

Note that the package installed as `python-dotenv` is imported as `dotenv`, and that `anthropic.Anthropic()` is called with no arguments. Later cells use `requests` to fetch Wikipedia summaries, `pydantic` to define the shape of Claude's extraction output, and `client` to make the calls to Claude.